A spreadsheet uploaded last week for analysis with Claude is still in storage today unless it was explicitly deleted or its configured expiration has arrived. Nothing else is named as ending retention. That persistence is what lets many requests share one `file_id` without sending the content again. It is also the retention detail that accompanies a "Not eligible" status for zero data retention (ZDR). The feature that behaves this way is Claude Platform's Files API, at `/v1/files`.